What happens when a model declines partway through a chapter? The team behind a crime-fiction writing app on `claude-opus-5-6` currently shows an apology and drops the turn. Their Claude API requests enable Resumable Messages, the beta feature (header `resumption-2026-10-08`) that continues an unfinished turn from a resumption token.

With Resumable Messages, another model can take over a refused turn through fallback.

Two cautions apply. A fallback credit token comes from a request made without Resumable Messages, so its retry must also be sent without `resumption`. A request carrying a fallback credit token and no resumption token gets a 400 `invalid_request_error` with the code `resumption_token_required`.

If the team holds no usable token and instead asks Claude to continue with a new `user` message, the refused turn's `tool_use` calls must not be run. Each call, apart from skipped ones, gets an error `tool_result` at the start of that message.